**Side effect of `mask` in `sandbox.credentials.files` on Linux and WSL2**

A `"mode": "mask"` entry in Claude Code's `sandbox.credentials.files` gives sandboxed commands a sentinel (placeholder) copy of a credential file. Claude Code also hides a set of common credential locations by default. When the masked file sits inside a directory that is hidden by default, the rest of that directory can become readable to sandboxed commands on Linux and WSL2.